A field geologist returns to the office on Thursday after three days at a site. A summary of the last 24 hours would miss most of her absence, and a seven-day summary would repeat things she has already read.

Anthropic's Enterprise Search plugin covers this case. Its digest command, which has Claude summarize recent activity across a user's connected tools, accepts a custom time range through the `--since` flag. The flag takes either a relative day or a date, as in these examples:

```
--since yesterday
--since Monday
--since 2025-01-20
```

Because the geologist left on Monday, `--since Monday` gives her the window she needs. The fixed alternatives are `--daily`, for the last 24 hours, and `--weekly`, for the last 7 days, and neither matches her trip.